Ordinary bash commands are how Claude reaches packaged expertise on Claude Platform. The material lives in directories on a virtual machine, within a code execution environment where Claude can access the filesystem, use bash and run code. One such directory, `skills/pdf/`, holds `SKILL.md`, `forms.md`, `reference.md` and the script `extract_fields.py`. Directories of this kind, with instructions, reference files and executable code, are what Agent Skills are.